**Briefing: what the Quality Supervisor plugin contains**

Quality Supervisor is a plugin in the Claude marketplace, listed at claude.com/marketplace/plugins/quality-supervisor. The listing describes it as agentic QA (quality assurance) quality-intelligence for Qase. Its work is driven through the Qase MCP server, and Qase is the system of record.

**Connection.** One connector, named Qase, comes with the plugin. It connects to `mcp.qase.io`.

**Analysis components.** Eight are listed, each named for the job it does:

1. `analyzing-change-impact`
2. `analyzing-test-coverage`
3. `analyzing-test-flakiness`
4. `assessing-release-readiness`
5. `linking-test-cases`
6. `prioritizing-automation-candidates`
7. `reporting-quality-pulse`
8. `triaging-test-failures`

**Command.** The plugin supplies `/quality-report`, which runs a full Quality Supervisor sweep on a Qase project and produces a consolidated quality report.

**Supervisor.** A component called `quality-supervisor` is described in the listing as an autonomous QA quality supervisor for Qase. It takes a quality question and routes it to the right analysis, which may be coverage gaps, failure triage, flakiness or release readiness. The reports it produces are evidence-backed, according to the listing.

**PreToolUse.** The last item is a `PreToolUse` component, which runs before a tool call.

The `/quality-report` command and the `quality-supervisor` component are distinct items. The command sweeps a project and consolidates the findings in one report, while the supervisor directs a question to the analysis that fits it.